**A process that won't start without its launcher**

Claude Code never falls back to an unwrapped process when a configured launcher is unusable. It declines to start the affected process and prints a message stating why. A typical reason is that the launcher path doesn't point to an executable regular file, as in ``CLAUDE_CODE_PROCESS_WRAPPER: launcher `/opt/corp/launcher` is not an executable regular file``. The first word of the message identifies the setting at fault: the environment variable `CLAUDE_CODE_PROCESS_WRAPPER`, which holds the path of the launcher executable.